Joao Banda runs a game studio's repository, which contains a folder of vendored code and a folder of examples that he does not want scanned. He would also prefer to read results in an uploaded artifact than in pull request comments. The claude-code-security-review GitHub Action has optional inputs for each wish.

`comment-pr` decides whether findings are posted on the pull request, and `upload-results` decides whether results are uploaded as artifacts. Both default to `true`, so Joao needs to change only the first. `exclude-directories` accepts a comma-separated list of directories to leave out of scanning and has no default.

```yaml
- uses: anthropics/claude-code-security-review@main
  with:
    claude-api-key: ${{ secrets.CLAUDE_API_KEY }}
    comment-pr: false
    exclude-directories: vendor,examples
```